**Q: To time Chain 5 in the claude-for-manufacturing plugin, I assume a start stamp and an end stamp are all that gets recorded?**

No, Chain 5 ("supplier-caused escape to alternate source") is instrumented with three timestamps, not two. The first is `escape_detected_at`, which opens the window. The `ncr-writeup` skill stamps it, it is carried forward from the `ncr.md` contract, and it is required when `escape_occurred` is true, meaning that nonconforming parts reached a customer. The middle stamp is `determination_made_at`, a required field that `root-cause-capa` sets when it raises the supplier-caused flag. The last is `rfq_issued_at`, marking when the request for quotation (RFQ) was issued. The `supplier-quote-request` skill records it, and it closes the window.